**`stream_events` in the Ruby SDK (Claude Managed Agents, beta)**

`client.beta.sessions.events.stream_events(session.id)` opens a server-sent events (SSE) stream of a Managed Agents session's events. The returned object is consumed with `each`. It delivers only events that occur after it opens, so call it before posting the `user.message`. The posting method is `send_`, whose trailing underscore avoids shadowing `Kernel#send`.

```ruby
stream = client.beta.sessions.events.stream_events(session.id)

client.beta.sessions.events.send_(
  session.id,
  events: [{
    type: "user.message",
    content: [{type: "text", text: "Summarize the repo README"}]
  }]
)

stream.each do |event|
  puts event.type
end
```